**The final meeting summary in the Zoom plugin's RTMS example**

Key topics discussed, decisions made, action items with owners, and follow-up items are the four parts requested in the closing summary of the Zoom plugin's RTMS OpenAI/GPT example. Before that `gpt-4` request is sent, the timer that produced a summary every 5 minutes is cancelled, and the result is logged under the label "Final Summary:". Both steps sit in the `onLeave` handler of the `@zoom/rtms` client.

```javascript
client.onLeave(async () => {
  clearInterval(summaryInterval);
  // final openai.chat.completions.create request with model: "gpt-4"
});
```